The How We Claude Code workshop in anthropics/cwc-workshops ships its three phases in two different forms. Phases 1 and 2 are prompts only: each folder contains a `PROMPT.MD` file, and users run these prompts themselves to reproduce the spec and the design explorations. Phase 3 is different, because it is delivered as the fully built artifact.